# Setting up an organization policy for Claude Approvals

Claude Approvals normally takes its review rules from each repository's `.claude/approvals.yml`. An *organization policy* lets one file supply rules for a whole GitHub organization. It lives in a single config repository.

## Create and merge it

1. Make a repository called `claude-config`.
2. Install the Claude GitHub App on all of the organization's repositories. A repository without the App is not subject to the rules.
3. Turn on protection for the default branch of `claude-config`. Whoever can push to that branch can rewrite the rules that your other repositories follow.
4. Write the rules in `.claude/approvals.yml` inside `claude-config`, starting each `paths` pattern with `org:`, as in `"org:*/src/**"`.
5. Save any custom classifier that the rules use in `claude-config` too, in `.claude/classifiers/<name>/`. The organization policy can name it `repo/<name>`, and policy files in other repositories name it `org/<name>`.
6. Merge the file into the default branch of `claude-config`.

## Test it

Pick a repository that has no policy file of its own. Open a pull request there that changes a file matched by the organization's rules, then confirm that the **Claude Approvals** check appears. If the policy has a `mode: observe` line, the check shows what the rules would decide.

## Enforce it

Enforcement takes two further actions in two places:

- In `claude-config`, remove the `mode: observe` line if the file has one.
- In each repository that the rules match, make the **Claude Approvals** check required.